**JSON parse errors on some tool call inputs in Compliance API remote session transcripts. Cause?**

Most likely those inputs were cut short. The remote session messages endpoint (Claude Enterprise only) limits tool blocks with `tool_use_input_max_bytes` and `tool_result_max_bytes`, each 10,000 bytes by default. A block shortened by either cap is marked `"truncated": true`, and a shortened `tool_use` input is no longer valid JSON.

Check the `truncated` flag first and parse tool inputs only from untruncated blocks. When you need the content of a truncated one, fetch the transcript again with a higher cap, such as `tool_use_input_max_bytes=-1` for the server maximum of about 1 MiB per string, then check the flag again.